**I narrowed down which folders Claude Desktop can reach in Organization settings. I assumed Claude Duet for Mac would just get the same approved folders, but members say folders are gone completely. Is that a bug?**

No, that's how it works. When an organization limits Claude Desktop's folders in Organization settings, folders aren't available in Claude Duet for Mac at all. The app doesn't switch to your narrower set of folders. The feature in question is the one that lets Claude search and read files in folders a member adds under Settings > This Mac. As long as your organization keeps that Claude Desktop folder limit in place, members of your organization can't use folders in Claude Duet.